A quality manager once caught a report whose control chart was right but whose caption misstated how far a reading exceeded the limit. She now checks every such sentence by hand and wants reports where the words match the arithmetic.

Anthropic's Claude for Manufacturing plugin addresses this in its root-cause-capa skill, which tells Claude to print every figure from the computation, including the comparisons. The control limits, the measured value and how many times over the limit that value is all come out of the same code. They go into the figures block, the part of the output that holds computed numbers, and the prose quotes that block.

The skill gives its reason directly: "Computing a limit in code and then dividing by it from memory is how a correct chart gets a wrong sentence written under it."